**Q: curl against Claude Platform on AWS: is `x-amz-security-token` always needed?**

No, it depends on the kind of AWS credentials that sign the request. Temporary credentials, such as those from an IAM role, SSO or STS, require the `x-amz-security-token` header. Long-term IAM user credentials don't, and in that case you should leave the header out. So a cURL command written for an SSO session needs that header removed if you rerun it with an IAM user's long-term keys. This manual choice applies to cURL. The SDK clients for Claude Platform on AWS (in beta), such as Python's `AnthropicAWS`, make the decision automatically according to where the credentials came from.